Here is what Claude reads when a CSV file finishes saving during a screenshot taken with the Claude API's browser use tool (`browser_toolset_20260801`):

```text
Screenshot captured.

Download completed with download_id: dl-1, URL: "https://example.com/pricing/price-list.csv". Saved to "/home/user/downloads/price-list.csv". Size: 48213 bytes.
```

The application wrote only the first line, as the text block beside the image. The API generated the last line from structured data in the same result: a `browser_state` block that lists every open tab and holds a `download_completed` entry.

```json
{
  "type": "browser_state",
  "tabs": [
    { "tab_id": "tab-2", "title": "Pricing", "url": "https://example.com/pricing", "active": true }
  ],
  "state_changes": [
    {
      "type": "download_completed",
      "download_id": "dl-1",
      "url": "https://example.com/pricing/price-list.csv",
      "path": "/home/user/downloads/price-list.csv",
      "size_bytes": 48213
    }
  ]
}
```